`docker compose logs mcp-proxy` and `docker compose logs cloudflared` each have an expected match count after the MCP tunnels quickstart stack starts (Claude Platform, research preview). On macOS and Linux:

```bash
docker compose logs mcp-proxy | grep "route configured"
docker compose logs cloudflared | grep "Registered tunnel connection"
```

The first command should print a single line, for the `echo` route to the sample MCP server. The second should print four lines. If either prints nothing, the containers may still be starting; rerun it.